Receptionists at a veterinary clinic want to check, once a week, what the appointment agent has written down about each pet. The developer's workaround is to start a Claude Managed Agents session and ask the agent to recite and fix its own notes.

No session is needed for this. The notes live in a memory store, a workspace-scoped collection of small text files that persists across sessions, and the clinic's backend can manage those files directly through `client.beta.memory_stores.memories.*` in the Python SDK. These host-side calls are meant for review workflows, correcting bad memories, and seeding stores out-of-band. A review screen can use `list` and `retrieve`, a correction uses `update`, and pre-loaded material uses `create`.

Memory stores are in public beta under the `agent-memory-2026-07-22` header, which the SDK sets automatically. Adding `managed-agents-2026-04-01` to these calls returns a 400.